**Relative time windows in Notion queries**

An empty object, `{}`, is the value passed to each of the seven relative conditions in the Notion API: `past_week`, `past_month`, `past_year`, `this_week`, `next_week`, `next_month` and `next_year`. The other options are `equals`, `before`, `after`, `on_or_before`, `on_or_after`, `is_empty` and `is_not_empty`. Date conditions also work on `created_time` and `last_edited_time` properties. Anthropic's notion-api skill in claude-tag-plugins gives this full set for the property shaped `{start, end?, time_zone?}`, which is the `date` type.